**Q: I figured the Safety Cases API was standalone. Someone says our blanket 400s might be about the Compliance API. How is that related?**

The Safety Cases API needs the Compliance API to be turned on, so your colleague has named one of the two things to verify when every request fails with a 400 error.

First, confirm that the Compliance API is on, and go through its setup if it isn't. Second, confirm that each request sends the `anthropic-version` header. Check both items, even if the first one turns out to be a problem.

A 400 on a request to read a flagged message has a separate check: look at `error.details.error_code` in the response for the cause.